**Q: I keep hearing that Slack has AI built in now. Whose models does it use, and how does Anthropic describe the relationship?**

Slack builds its AI features on Anthropic's Claude models, and it does so through the Claude Platform. Anthropic's customer case study on Slack says the company teamed up with Anthropic as a key AI collaborator, with the stated aim of changing how teams communicate and access knowledge. The case study identifies Slack as a Salesforce company, classifies it as a large software company located in North America, and calls it "the agentic work operating system." Its title sums up the theme: "How Slack, a Salesforce company, unlocks organizational knowledge with Claude."